A scheduled task that depends on a connected folder gets no question about following that folder after a rename or move, and Claude is left unable to reach it. One type of deployment behaves the same way: an organization that supplies its own model provider for Claude Desktop without also hosting sessions on its own servers. Neither case triggers the renamed-folder prompt, even on macOS 14 or later, so the folder must be reconnected at its new location.